**`inferenceGatewayOidcAuthFlow` in Claude Desktop**

`inferenceGatewayOidcAuthFlow` is a Claude Desktop configuration key for single sign-on to an LLM gateway. It can run the sign-in through the OS identity broker in place of the browser. The key accompanies the pair that turns single sign-on on, `inferenceCredentialKind: "interactive"` and `inferenceGatewayOidc`. One exception applies: Microsoft Entra tenants in GCC High or DoD sign in through the system browser and don't use the OS identity broker.